**I assumed Claude Enterprise spend limits could only be set for the whole organization. Can we be more granular, say per team or per person?**

They are more granular than that. In Claude Enterprise, spend limits apply at three levels: the organization, the group, and the individual member. Two related controls add further options. Pooled group budgets give a group one shared monthly amount that its members draw from. Model entitlements work on a different axis, setting which models each role can use. An admin could therefore limit an individual member's spending, fund a group from a common monthly pool, and decide by role which models are available.